**Q: Which model did Anthropic point to for long, multi-step agent jobs in early 2026? Any gotcha before I swap it into my prompt templates?**

That was Claude Opus 4.6, launched on February 5, 2026 as Anthropic's most intelligent model for complex agentic tasks and long-horizon work. The gotcha concerns prefilling, the technique of writing the start of the assistant message yourself so the model continues from it. Claude Opus 4.6 does not support prefilling assistant messages. Check your templates for any that end with a partly written assistant turn, such as an opening brace meant to begin a JSON reply, and rework them before switching. The same launch also deprecated manual thinking with `budget_tokens` for Claude Opus 4.6 and recommended adaptive thinking instead.